**Q: Is Amazon, Anthropic, or my team supposed to provision the S3 bucket and KMS key for EFS? And are AWS's instructions enough on their own?**

Whoever holds the bucket and key creates them, and that is either your platform or the end customer. For Enterprise Frontier Safeguards (EFS) on Amazon Bedrock, the holder follows AWS's bucket and key instructions and applies EFS settings on top, including these:

* Use the Region where the end customer's Bedrock project will be created.
* Set `aws:SourceAccount` in both the bucket policy and the key policy to the platform's AWS account ID, not the end customer's.
* Add S3 event notifications for `review-cases/` and `review-notices/` so that no Safety Case goes unnoticed. The holder of the bucket and key is also the party that reviews Safety Cases.